**`ttlMs` compared with TTLs in other systems**

`ttlMs`, the freshness field that SEP-2549 (created 2026-04-09, Final) adds to Model Context Protocol (MCP) results, uses integer milliseconds. The proposal compares this with four existing mechanisms:

| System | Unit |
| - | - |
| HTTP `Cache-Control: max-age` | Integer seconds |
| DNS TTL | Integer seconds |
| GraphQL `@cacheControl` `maxAge` | Integer seconds |
| gRPC `grpc-retry-pushback-ms` | Milliseconds |

Only the gRPC mechanism shares the unit. It is a server-provided retry hint, a different use case with a similar pattern. SEP-2549 is a historical record, and the current MCP specification is authoritative.